**Guarding against instruction injection through skills**

Because a skill's YAML header is placed in Claude's system prompt, malicious text written there could inject instructions. That risk is the stated reason for two prohibitions: no XML angle brackets (`<` or `>`) anywhere in the header, and no use of the reserved words "claude" or "anthropic" in the skill's name. Anthropic's guide to building skills for Claude lists both under its security restrictions for frontmatter.